**Q: How do I get the document ID that a user supplies into the text of my MCP prompt? I'm writing the server in Python.**

Use an ordinary Python f-string. A Model Context Protocol (MCP) prompt is a function that builds pre-written instructions for Claude, and its arguments can be interpolated into the prompt text. You then return that text as a single user message:

```python
from mcp.server.fastmcp.prompts import base

def format_document(
    doc_id: str = Field(description="Id of the document to format")
) -> list[base.Message]:
    prompt = f"""
Your goal is to reformat a document to be written with markdown syntax.

The id of the document you need to reformat is:

{doc_id}
"""
    return [
        base.UserMessage(prompt)
    ]
```

The value of `doc_id` replaces `{doc_id}` in the text. Place the `@mcp.prompt` decorator, with a `name` and `description`, above the function to define it as a prompt.